# Code review: MCP tool names in a Python Claude Agent SDK agent

A participant in Anthropic's Agent SDK workshop submitted these settings for a support agent. `mcp_servers` registers MCP servers, which supply tools, and `allowed_tools` names the tools to allow. In this example the server's internal name is `helpdesk`, and the tool name `lookup` is illustrative.

```python
mcp_servers={"support": ...}
allowed_tools=["mcp__helpdesk__lookup"]
```

**Blocking: the prefix is wrong.** Tool names follow `mcp__{server_key}__{tool_name}`, and `server_key` is the dict key in `mcp_servers`. The server's internal name plays no part. The key here is `"support"`, so the entry should be:

```python
allowed_tools=["mcp__support__lookup"]
```

**How the bug shows up.** One symptom is an error of the form "Tool 'mcp__X__Y' not found", which means the model tried to call a tool that was never registered. The other looks like a hang: with a wrong server prefix or a misspelled name in `allowed_tools`, the agent may loop on attempts to call the tool. The console then shows repeated failed tool calls.

**Convention to follow.** Workshop breakouts use the category name as the server key, which is why `"support"` yields `mcp__support__*`. The guided demo uses `"research"`, set in `build_options()` in `agent.py`, so names copied from it start with `mcp__research__` and need a new prefix here.

**Note on testing.** A correct name does not guarantee a call, since the model decides whether to use an enabled tool. A request like "say hi" needs no tools and will not exercise the fix. Ask for something that requires a lookup, or state it outright, as in "Use your research tools to find...". Check too that the system prompt still encourages tool use, as the starter prompts do.